Something changed after a public library's cataloging tool began naming the model at the start of each job. Its agent in Claude Managed Agents is saved like this:

```json
{"id": "claude-opus-5-6", "effort": "max", "inference_geo": "us"}
```

The new code creates each session with a `model` override, a value used for that session only, containing just an `id`. The developer assumed the other settings would be inherited.

They aren't, because the override replaces the agent's `model` object in full and nothing is merged. With `effort` missing, the session runs at the default effort level of the model named in the override. With `inference_geo` missing, the agent's geography pin is cleared for that session, and requests follow the workspace's default inference geo. The fix is to write every wanted setting into the override's `model` object. An unsupported effort level there returns a 400.